**Briefing: keeping Claude's output on-brand at Brainlabs**

**Company.** Brainlabs runs media and advertising campaigns for mid-sized and enterprise clients in a range of industries. The media agency has offices across the US, UK, LATAM and APAC, and its strategists, media planners, data scientists and creative leads number roughly 1,000.

**Deployment.** Anthropic's customer case study reports that Claude Cowork, which takes recurring tasks from employees and returns finished work, reached about 1,000 people at Brainlabs over four weeks, against an original target of one week. In those four weeks employees authored roughly 400 skills, meaning custom automations that extend Claude's capabilities. The adoption rate in North America was 91%.

**Visual consistency.** One skill in which Brainlabs invested heavily is its brand skill. It produces presentation decks, social graphics and one-pagers that stay on-brand without a designer in the loop.

**Written consistency.** Writing is a daily part of almost everyone's job at the agency. Brainlabs preloaded Cowork with two inputs, the company's style guide and each person's individual writing style. According to the case study, drafts therefore arrive around 80% of the way there in Brainlabs's voice, and the writer does not begin from a blank page. Global CEO Dan Gilbert said: "That's a real quality lift, especially for people whose core job isn't writing."

**How the two mechanisms differ.** The brand skill is one entry in the skills library and covers three named formats. The writing setup is preloaded into Cowork itself, and its lift is reported agency-wide.